Fallback, on the Claude API, takes a request that ended in a refusal and submits that same request to a different model. A refusal is the response returned when a safety classifier declines a request. The second model can usually answer, since safeguards differ from one model to the next. One trade-off applies: the user's answer is written by the fallback model, and that model might be less capable than the one first chosen.